**The words supply the name, so the logo stays hidden**

"Sign in with Claude" already identifies the control, which is why its logo is kept from screen readers. On the web, the HTML button does this with `aria-hidden="true"` on its `<svg>` element. An app that builds the button without HTML, on mobile or desktop for example, has to hide the logo as well. The rule covers sign-in and Linked billing buttons in the Claude Platform OAuth beta that draw their logo from `claude-logo.svg`.